# Reading the Version String: What Each `web_fetch` Type Brings and Gives Up

In a Messages API request, the `type` of the web fetch tool entry selects one of four available versions. Web fetch retrieves webpages and PDFs for Claude, and the version decides which features come with it and how it stands under Zero Data Retention (ZDR).

| `type` | Features | Microsoft Foundry hosted on Azure | Excluded from Legacy ZDR and EFS ZDR by default |
|---|---|---|---|
| `web_fetch_20250910` | Basic fetch | Supported | No |
| `web_fetch_20260209` | Dynamic filtering only | Not supported | Yes |
| `web_fetch_20260309` | Dynamic filtering and cache bypass | Not supported | Yes |
| `web_fetch_20260318` (latest) | Dynamic filtering; adds response inclusion control for agentic workflows | Not supported | Yes |

Foundry deployments hosted on Anthropic accept all four.

Dynamic filtering lets Claude 4.6 and later models and Claude Mythos Preview run code that prunes fetched content before it reaches the context window. Only `web_fetch_20250910` lacks it, and its presence explains the last column. The workaround for the three newer versions is to turn filtering off with `allowed_callers` in the tool entry:

```json
{
  "type": "web_fetch_20260309",
  "name": "web_fetch",
  "allowed_callers": ["direct"]
}
```

Three points hold whichever row is chosen. The tool's ZDR eligibility is subject to restrictions on Covered Models. Fetched web content is returned in the API response. And the publisher of a fetched site might retain request data, including the URLs fetched and request metadata, under that publisher's own policies.